**Fluent, assured and about something else**

A response can sound certain while answering a question that nobody asked. The model grading a Claude app's outputs ought to fail it, just as it ought to fail a blank string and a bare "I don't know." Handing those three responses to the grader and confirming three failures checks the model judge, and the check belongs in the minimum audit that precedes any paid eval run.